When a session started on one host needs to be resumed on a different host, the TypeScript Agent SDK can mirror its transcript to an external backend. You supply that backend as a `SessionStore` through the `sessionStore` option. How the store is flushed is a separate setting with two values: `'batched'`, which applies when nothing is specified, and `'eager'`. That setting is the alpha option `sessionStoreFlush`, and setting it without a `sessionStore` has no effect.

```typescript
import { query } from "@anthropic-ai/claude-agent-sdk";

const result = query({
  prompt: "Start the migration",
  options: { sessionStore: externalStore }, // flush mode defaults to 'batched'
});
```